**The skill listing and its budget in Claude Code**

So that Claude knows which skills exist, Claude Code loads a listing of skill names and descriptions into context. The listing has a character budget that scales at 1% of the model's context window. Every skill name is always present. When the listing overflows, Claude Code drops descriptions, beginning with the skills invoked least, so the most-used skills keep their full text. A dropped description takes with it the keywords Claude needs to match a request.

Several tools show the state of the listing. `/doctor` estimates its context cost and its biggest contributors. `/skill-doctor` finds skills worth turning off; it requires v2.1.252 or later, isn't available in sessions that skip feature-flag fetching, and doesn't produce its report over Remote Control. An over-budget listing also writes a warning to the debug log, which `--debug` makes visible. The Skills row in `/context` gives the listing's size after the budget is applied, matching what the model receives. Before v2.1.196, that row counted every description in full and could show a value several times larger than the configured budget.

An overflow can be relieved from either side. The budget grows with the `skillListingBudgetFraction` setting (`0.02` means 2%) or with the `SLASH_COMMAND_TOOL_CHAR_BUDGET` environment variable, which takes a fixed character count. Demand shrinks when low-priority skills are set to `"name-only"` in the `skillOverrides` setting, which lists them without a description.